Once an administrator switches web search off in the Claude Console (platform.claude.com/settings/capabilities), a Messages API request from that organization that carries the `web_search` tool fails outright. A developer will not find an error code within a search result, because the failure happens at the request level. It arrives as a 400 `invalid_request_error` whose text states that web search is not enabled, and the place to look is the organization's Console setting.